An astronomy club's stargazing-forecast bot is moving to keyless deploys, and its maintainer needs to know which settings the GitHub Actions job must carry.

With Workload Identity Federation, the job authenticates with a GitHub identity token rather than a stored API key. A job that runs `ant apply` (the `ant` CLI command that syncs Claude API resources with files) this way sets four variables in its `env` block:

```yaml
env:
  ANTHROPIC_FEDERATION_RULE_ID: fdrl_...
  ANTHROPIC_ORGANIZATION_ID: 00000000-0000-0000-0000-000000000000
  ANTHROPIC_SERVICE_ACCOUNT_ID: svac_...
  ANTHROPIC_IDENTITY_TOKEN_FILE: /tmp/gha-jwt
```

The first names the federation rule, the second is the organization's UUID, and the third names the service account. The last is a file path, where an earlier step writes the identity token. The IDs shown are placeholders for the club's own values. Both the federation rule and the service account have to be created before the workflow runs, since the variables only point at them.